Yesterday the script worked. A developer building a crossword clue generator on the Claude API opens a fresh terminal this morning, runs the same file, and finds that her credential is no longer being picked up.

The cause is how she set her Developer API key, the secret that lets code call Claude. She ran this command:

```bash
export ANTHROPIC_API_KEY="sk-ant-..."
```

It sets the environment variable for the current shell session only, so a new shell doesn't have it. Running the command again in the new terminal, with her real key in place of `sk-ant-...`, restores the variable, and the SDK and the CLI read it automatically.

Setting the key for every new shell, or on Windows, is a separate procedure. It is covered under "API key" on the CLI authentication options page of the Claude Platform docs.